**What changed in beta user profiles?**

*I've used the beta user profiles resource in the Python SDK for a while and assumed it always sends its own beta value. After upgrading, the fields look different. What happened?*

Version 2.18.0 (2026-12-07) of the Anthropic Python SDK reworked it. The beta user profiles resource stopped sending a beta value by default and took on the same fields as the generally available resource, plus `policy_attestations`. It kept the enrollment URL method. The additions were `policy_attestations`, eligibility list methods (list, retrieve and download), `programs`, `enforcement_status`, `enforcement_actions`, and a filter on enforcement status when listing. Reading or writing `policy_attestations` required passing the beta value `platform-efs-attestation-2026-11-05`. The release also removed `trust_grants`, `external_id` and `external_user_onboarded_at`.